**In our client, every `404` counts as permanent. Is there an exception we should code for with Claude project tags?**

There is exactly one for projects. A project that was created moments ago can return a `404` error from the Admin API for project tags (beta) for a short time, and the fix is to send the request again. Your own code has to do that, because the SDK doesn't retry this error.

Keep your permanent-failure rule for every other `404` on a project, and don't retry those. They mean that the API can't find the project, so check the ID that you sent. In practice, the retry branch needs one condition: whether the project was only just created.